An afternoon disappears while an engineer at a film-location scouting service tries one search after another, looking for access entries about the safety data kept in a studio's storage bucket. The service offers Enterprise Frontier Safeguards (EFS) on Claude Platform and reads Access Transparency records from its Compliance API Activity Feed.

A better query won't help. On Claude Platform there is currently no Access Transparency record for safety data in a bucket. The studios' Sealed Safety Data has none as a result, so an empty search for it isn't a sign of a bug in the engineer's code.

The Activity Feed is still where the service checks the Access Transparency records that do exist. Those can be traced to a studio through `user_profile_id`, or through the message ID in `resource_details.id` matched against the service's log.